The `usage` fields of a Claude API response, such as `cache_read_input_tokens` and `cache_creation_input_tokens`, are the only ground truth that prompt caching is working. They matter because the costliest caching failure in production is silent. Requests continue to succeed, no error is raised, nothing announces the problem, and the sole effect is a higher bill.